**Decision guide: can a retry on Claude Sonnet 5 keep its credit token?**

After a Claude model refuses a request, your own retry can send a credit token to redeem fallback credit. Claude Sonnet 5 (`claude-sonnet-5`) is a permitted fallback model for Claude Sonnet 5.6, which also permits `claude-sonnet-5-5`, and it is the sole one for Claude Sonnet 5.5. Several request features force you to give up the token when Claude Sonnet 5 is the target.

**Does `messages` contain `system` messages?** Claude Sonnet 5 doesn't support them. Omit them from the retry and send no token. Keep them in your stored history, removing them only from what you send.

**Does the conversation use per-message effort?** Claude Sonnet 5 lacks it, so both the effort message and the token come out. The rule differs for Claude Opus 4.8, which also lacks the feature: there a token retry leaves the message in, and drops message and token only after a 400 error for that message. With no token, the message is left out for either model.

**Did the refused request use `thinking: {"type": "between_tools"}`?** Only Claude Sonnet 5.5 accepts that type. You can leave out `thinking` or set a type that Claude Sonnet 5 accepts. The token survives only if you leave the field out and the refused request sent `server-side-fallback-2026-07-01`.

**None of these apply?** Send the token, remove `fallbacks`, and change nothing beyond what the fields-that-must-match rules permit.